# Decision guide: runtime failures in the Zoom Meeting SDK on Linux

The partner-built Zoom plugin for Claude (in anthropics/knowledge-work-plugins) includes a Meeting SDK Linux reference that pairs common symptoms with fixes. Find your symptom below.

**Does the app hit a segmentation fault on AuthSDK?** The OpenSSL version is incompatible, since the SDK needs 1.1.x. On Ubuntu, install the `libssl1.1` package:

```bash
cd /tmp
wget http://security.ubuntu.com/ubuntu/pool/main/o/openssl/libssl1.1_1.1.1f-1ubuntu2.20_amd64.deb
sudo dpkg -i libssl1.1_1.1.1f-1ubuntu2.20_amd64.deb
```

**Is the message `libGL error: MESA-LOADER: failed to open swrast`?** Install the Mesa packages for your distribution.

```bash
# Ubuntu
apt-get install mesa-libGL mesa-dri-drivers

# CentOS
yum install mesa-libGL mesa-libGL-devel mesa-dri-drivers
```

**Is `libxcb-image.so.0` or `libxcb-keysyms.so.1` reported as not found?** XCB libraries are missing, and their package names differ between the two systems.

```bash
# Ubuntu
apt-get install libxcb-image0 libxcb-keysyms1

# CentOS
yum install xcb-util-image xcb-util-keysyms
```

**Is there no audio inside Docker?** Write the `zoomus.conf` file before the app runs.

```bash
mkdir -p ~/.config
echo -e "[General]\nsystem.audio.type=default" > ~/.config/zoomus.conf
```

**Does raw recording refuse to start?** The app has no recording permission, and the reference offers three remedies:

1. Wait for the meeting host to grant recording permission.
2. Set `recording_token` in the config, using a token from Zoom's Recording Token API.
3. Use `onBehalfOf_Token` to join the meeting as host.